**`httpx2>=2.0` as a declared dependency**

`httpx2>=2.0` is the requirement a project adds when its own code imports `httpx2` after moving to the `anthropic` Python SDK 1.x. Such imports become necessary wherever HTTP objects cross the boundary with the SDK. Anything formerly built from `httpx` and handed to the SDK, or received back from it, must come from `httpx2`, the maintained fork that 1.x uses. Custom transports, auth flows and event hooks are all included. Use of `httpx` that has nothing to do with the SDK can remain.

```text
httpx2>=2.0
```